The Organization settings > API page in a Claude Enterprise organization looks different depending on role. The Primary Owner is the only one who can turn the Compliance API on or off there; that API programmatically pulls activity feed events, chat data, and file content. Owners see the page without the Compliance API toggle, and Admins do not see the page at all.